**Q: I wrote a reply on my pull request along the lines of "looks good to me, @claude steward can you take over?" I got the little eyes emoji, so I assumed PR Steward was running, but nothing else has happened. What did I miss?**

The 👀 reaction alone doesn't mean that Claude Code's PR Steward started. After the reaction on github.com, look for the `claude-pr-steward-watching` label. If the label is missing, check where the command sits: it belongs at the start of a top-level comment, and yours was in the middle of a reply. Post a new top-level comment that begins with `@claude steward`.

Should the label still not appear, check the other reasons for not starting, such as a draft, a fork, a bot author, or a setting that keeps PR Steward off.